The new archive's documentation contains the table of action names for self-hosted Claude Managed Agents 0.20.0; search it for `authorizer@v1` to find the table. It matters if your own authorization service controls access instead of the built-in roles. Add the new names to that service's rules and grants before upgrading the servers. Don't remove the old names for as long as you might roll back, because the old release still uses them.